A developer who wants the Claude API's full ten-model list for per-message effort (the beta way to change effort partway through a Messages API conversation) can find it on three other offerings. The list covers Claude Fable 5.2 and 5.1, Claude Mythos 5.2 and 5.1, Claude Opus 5.6, 5.5 and 5, Claude Sonnet 5.6 and 5.5, and Claude Haiku 5.5. The offerings that share it are Microsoft Foundry (hosted on Anthropic), Claude Models on Google Cloud (Anthropic managed) and Claude Models on Google Cloud (Google managed).